**Checking `message_start` for the refusal token and finding nothing**

*Streaming from Claude with `fallback-credit-2026-07-01`. Where should I read it, and are there edge cases to code for?*

You're reading the wrong end of the stream. In the fallback credit beta, a streamed refusal delivers `fallback_credit_token` and its companion `fallback_has_prefill_claim` in the final `message_delta` event, so wait for that event before you decide how to retry.

Two edge cases deserve code. First, some cloud platforms can leave out `fallback_has_prefill_claim` even though the token has a value, which means a missing field doesn't signal a missing token. Second, the retry on the fallback model may be refused too, and that refusal can return a new token. Run the same check on every streamed response, retries included.